**I read conflicting notes on where mid-conversation system messages work. Which is right?**

*We run on Amazon Bedrock, and an earlier note left me unsure whether the feature is available to us at all.*

Go by the entry from July 15, 2026, which corrected earlier availability notes. It stated that mid-conversation system messages (system messages placed partway through a conversation) were available on three models: Claude Fable 5, Claude Mythos 5, and Claude Opus 4.8. The platforms it named were the Claude API, Claude in Amazon Bedrock, and Claude Models on Google Cloud (Google managed). No beta header was required. So as of that date, Claude in Amazon Bedrock was covered, provided that your requests used one of those three models.